Pasting test questions into a throwaway script gets old for a developer at a climbing gym chain, who only wants to see how a Claude model hosted on Amazon Bedrock answers membership questions. The `ant` CLI does it in one terminal line:

```bash
ANTHROPIC_BEDROCK_REGION=us-west-2 ant messages create \
  --model global.anthropic.claude-opus-5-6 \
  --max-tokens 1024 \
  --message '{role: user, content: "Explain a belay check to a new member."}'
```

Two pieces do the Bedrock work. The `ANTHROPIC_BEDROCK_REGION` environment variable names the AWS region, here `us-west-2`. The `global.` prefix on `anthropic.claude-opus-5-6` picks the global endpoint, which dynamically routes requests to regions with available capacity and has no pricing premium. `--max-tokens` caps the reply, and `--message` holds the user turn with its role and content. Some Claude models on Bedrock need an earlier API version, so check that before pointing the command at a different model.